CursorBench is Cursor's internal benchmark for evaluating models on tasks that simulate real developer work. It was designed to capture the messy, underspecified ways engineers actually prompt their models, and Cursor, the AI coding agent company, runs all models through it. Nate Schmidt's team built it after noticing that scores on public benchmarks no longer lined up with how real developers received the models, as recounted in Anthropic's July 2026 customer story about Cursor.